The `Conditional` field in the anthropics/k12-teacher-skills rubrics limits when a criterion applies. If the field is non-empty, with a value such as `K-5` or `ELA-Gr8+`, the criterion counts only when that condition is met. When the condition is not met, the criterion is skipped, not failed. A criterion requiring CGI-style number talk structures, for example, applies to K-5 math only, and one requiring source range applies to social studies but not ELA.